Elena maintains her agency's gateway and named one route `my-gateway-claude-sonnet-4-6`. A designer who codes part-time reports that no such name exists in Claude Code's `/model` picker, the interactive model list, although a row reads `Sonnet 4.6`.

That row is Elena's route. When gateway model discovery (opt-in, for Anthropic Messages gateways) adds entries from `/v1/models`, Claude Code labels each one in this order:

1. The entry's `display_name`, if the gateway sends one that differs from the `id`.
2. Failing that, the model's name, if Claude Code recognizes the `id`.
3. The raw `id`, if it doesn't.

Her entry has no `display_name` and a recognizable `id`, so it appears as `Sonnet 4.6`. To show a label of her own choosing, she adds a `display_name` to that entry whose text isn't identical to the `id`.